**I've got three `ant` CLI profiles and want to sign out of just one that I'm not currently using. Possible without nuking the others?**

Yes, name it with `--profile`. The CLI has three sign-out forms:

```bash
ant auth logout
ant auth logout --profile client
ant auth logout --all
```

The second form is the one you want: it revokes the named profile's tokens on the server and deletes its credential.

The bare command targets the active profile, the one used when a command names no profile. It removes that profile's stored credentials, and the profile keeps its organization and workspace.

Stay away from `--all` here. It revokes the tokens on the server and removes every profile and credential, organization and workspace settings included.